`gha-deploy`, `github-actions` and `inference-worker` are valid Workload Identity Federation (WIF) resource names on Claude Platform because each fits `^[a-z0-9-]+$`, which permits lowercase letters, digits and hyphens. A name must also be between 1 and 255 characters long. It has to be unique within the organization for its own resource type, meaning among service accounts, among federation issuers or among federation rules.